**Q: I use a screen reader and figured Claude Code's accessible mode is simply on by default. Is it?**

No, it is opt-in. Claude Code 2.1.208 added screen reader mode, a plain-text rendering for screen reader users, and you turn it on in one of three ways. Run:

```bash
claude --ax-screen-reader
```

Or set the environment variable:

```
CLAUDE_AX_SCREEN_READER=1
```

Or add this to your settings:

```
"axScreenReader": true
```

A later release extended the mode. From Claude Code 2.1.210, screen reader mode announces permission mode changes aloud when you cycle through the modes with Shift+Tab.